**Q: Why does the Security posture page refuse to save when I re-attest to one particular control? I see no comment on it.**

A hidden comment may be the cause if your organization can no longer save comments. A comment is the written answer saved with an attestation on the Security posture page in claude.ai. Some data-handling settings, such as those of a HIPAA-ready Enterprise plan, can stop an organization from saving them. A comment saved before those settings applied stays stored, but the page hides it. To protect that hidden comment, the page usually refuses to save when someone attests to the same control again. Clearing the attestation deletes the comment, so contact your Anthropic account team first if you might need it.